Changing even one entry in an RBAC Group's Claude Code managed settings through the Claude API means sending the complete document, because the write replaces any stored document. That document is a JSON object of up to 1 MiB, counted as compact JSON in which non-ASCII characters are written as Unicode escapes. It travels in the request body of the Set RBAC Group Claude Code Managed Settings endpoint, a beta endpoint for Claude Enterprise organizations, under the parameter named `settings`.